`anthropic_beta_bedrock_agent` is a resource in the Anthropic Terraform provider, which is in public beta and is installed from the source address `anthropics/anthropic`. The resource manages a Claude Managed Agents `agent` on Amazon Bedrock. Three arguments are required: `execution_identity`, `model`, and `name`, the last being a human-readable name for the agent.

```terraform
resource "anthropic_beta_bedrock_agent" "example_beta_bedrock_agent" {
  execution_identity = {
    aws_role = { role_arn = "arn:aws:iam::111122223333:role/ExampleAgentRole" }
  }
  model = { id = "us.anthropic.claude-sonnet-5-5" }
  name  = "My First Agent"
}
```